Tomás maintains a recipe-lookup service, and developers at other companies keep asking how they can use it from their own AI applications. He wants to hand them his service instead of building a chat product of his own, and he is unsure which half of the Model Context Protocol (MCP) is his job.

His job is the MCP server. Building an MCP server is the path for distributing a service to other developers. The server is the side that provides tools. In the chatbot project from the Claude Academy course "Claude with Amazon Bedrock", for example, the MCP server offers one tool to read document contents and another to update them.

Tomás would not normally write an MCP client as well. Real-world projects typically implement only one of the two sides, and the client is for developers who want to connect to existing third-party MCP servers.